**Comparing the measures in Phase 8, "Measure what matters"**

Phase 8 of the agent implementation workflow in Anthropic's "Zero Trust for AI Agents" guide starts from a problem of visibility. A team whose agentic system operates as a black box cannot determine whether it is delivering the intended outcomes or has been compromised and is serving an attacker's objectives. The guide asks for three things: seeing what agents do, understanding why, and getting that information quickly enough to act. Its measures differ in what they track.

| Measure | What it tracks | The guide's position |
|---|---|---|
| Dwell time | Interval from anomaly occurrence to human awareness | Instrument before anything else |
| Coverage | Fraction of alerts investigated | Instrument before anything else |
| Decision explainability | Whether any agent action can be traced to its triggering input, with an explanation of why the agent chose that response | Not optional for regulated industries handling financial, health or personal data |
| Behavioral conformance | Whether actions align with intended policies and expected patterns | Set baselines during controlled deployment, then measure drift |
| Detection speed | How quickly the team learns of unexpected agent behavior | Within an hour for critical systems |

Dwell time and coverage come first because, in the guide's view, AI automation has the greatest leverage to move these two, and they matter most when exploit windows shorten. Detection speed is measured over the same interval as dwell time.

Explainability serves compliance demonstration, incident investigation and customer trust. Conformance watches tool usage patterns, output characteristics and decision distributions. An agent that abruptly prefers different tools, or whose outputs change in character, warrants investigation even when no individual action has triggered an alert.